**`MaxTokens` in Go and `max_tokens` in Rust without streaming**

`MaxTokens` in the Claude Go SDK can't exceed 21,333 on a non-streaming request, and a larger value gives an error. The Rust SDK applies the same threshold to its `max_tokens` field. This is SDK behavior rather than a Claude API rule. The C#, Java and PHP SDKs and the CLI never refuse on these grounds for the models in Anthropic's Claude models list. There, the request runs until its timeout.